**Why latency changes on the Claude API are measured alone, then together**

An application on the Claude API often has several candidate changes for cutting its wait: prompt caching, concurrent read-only tool calls, a tighter output shape, lower effort. Their effects do not simply add, so summing individual savings does not give the saving of the combination.

The method therefore has two stages. First, each candidate is compared by itself with the current setup. Second, the candidates that helped are switched on together and measured as one configuration. Every comparison in both stages follows the same conditions: the current and changed setups share one run and one set of tasks, they are interleaved, the client sees what production sees, and the prompt cache is warm.

Attribution also depends on how the code is organized. With one diff per change, the effect of each edit can be told apart from the rest. Each diff carries a tag. *Measured* means timed and checked on the project's eval, *quality not checked* means timed at most, and the remaining tag is *proposed*.

A final configuration is summarized by four things: seconds, quality, cost per task and the number of runs behind it. Beneath that summary, each kept change is credited with its contribution, in one of two ways:

- Where each change was measured alone, its own measured ratio is given and labeled as measured alone.
- Where the configuration came from a search over many competing settings, the contribution is how the result moves when that single change is taken out.

No billed run is made merely to fill in this breakdown.